**One advisor definition shared across many executors**

A service that routes requests to different Claude models might want a single advisor tool definition that pairs validly with all of them. In the Claude API's beta advisor tool, each executor (the request's top-level `model`) has its own list of accepted advisors. The tightest lists belong to Claude Fable 5.2 and Claude Mythos 5.2, which answer any outside choice with a 400, even the 5.1 version of either family. The two IDs that every list contains are `claude-fable-5-2` and `claude-mythos-5-2`.

```json
{"type": "advisor_20260301", "name": "advisor", "model": "claude-fable-5-2"}
```